**Runbook: bringing up a Python worker host for self-hosted Claude Managed Agents (beta)**

Follow these steps on each machine that will run an always-on `EnvironmentWorker`, the Python SDK class that polls for Managed Agents sessions.

1. **Prepare the working directory first.** It must be in place by the time the worker launches. On a fresh host, create `/workspace` and let the worker's user write there.
2. **Adjust for macOS.** Its root volume is read-only, so `mkdir` cannot make `/workspace`. Create `~/workspace`, run `echo ~/workspace`, and copy the printed path. A literal `~` won't do, since the SDK leaves it unexpanded.
3. **Export two variables.** `ANTHROPIC_ENVIRONMENT_KEY` holds the environment key, which is the worker's credential, and `ANTHROPIC_ENVIRONMENT_ID` identifies the environment.
4. **Build and start the worker** inside an async function. Note that one key feeds both `auth_token` and `environment_key`.

```python
import asyncio, contextlib, os, signal
from anthropic import AsyncAnthropic
from anthropic.lib.environments import EnvironmentWorker


async def main() -> None:
    key = os.environ["ANTHROPIC_ENVIRONMENT_KEY"]
    async with AsyncAnthropic(auth_token=key) as client:
        worker = EnvironmentWorker(
            client,
            environment_id=os.environ["ANTHROPIC_ENVIRONMENT_ID"],
            environment_key=key,
            workdir="/workspace",  # macOS: the output of `echo ~/workspace`
        )
        task = asyncio.create_task(worker.run())
        loop = asyncio.get_running_loop()
        for signum in (signal.SIGINT, signal.SIGTERM):
            loop.add_signal_handler(signum, task.cancel)
        with contextlib.suppress(asyncio.CancelledError):
            await task


asyncio.run(main())
```

5. **Take the host down with `SIGTERM` or `SIGINT`.** The handlers above turn either signal into a task cancellation. The worker can then stop its in-flight work item and upload changed memory files before exiting, an opportunity that killing the process outright does not provide.